Suppose many users abandon a funnel at one step, and the code shows a button positioned below the fold. A tool that sees the drop-off, reads the code and proposes a fix is the sample use case that Zain Lakhani gave for Pendo's current work. As Pendo's Chief AI Officer, he said most of that work pairs detection inside an application with cross-referencing against the codebase. He tied it to a shift in audience from dashboard-reading product managers to code-shipping "product engineers," the persona for which Pendo is building Novus.